**Q: If I skip `description` in a Claude Code slash command, it falls back to the first line of my prompt, right?**

Yes. According to the frontmatter reference in Anthropic's plugin-dev plugin, `description` is an optional string, and its default is the first line of the command prompt. The field sits in the YAML frontmatter, the metadata block at the top of the command file. It says what the command does, and that text appears in `/help` output.

To control what `/help` shows, set it yourself:

```yaml
description: Review code for security issues
```

Length matters for display: the reference recommends a maximum of about 60 characters for `/help`. That figure is given as a recommendation for a clean listing.